**Can the Claude API turn thinking off without telling me?**

*Surely a request with extended thinking enabled either thinks or fails with an error? I'm seeing successful responses with no thinking at all.*

There is a case where it does neither. When you use extended thinking (thinking type `"enabled"` with `budget_tokens`) and the assistant turn in progress doesn't begin with a thinking block, the Claude API serves the request with thinking off. No error comes back.

Two situations produce this:

1. Your code drops the thinking block during a tool loop, so the assistant turn you send back no longer opens with it.
2. The request ends with a prefill, meaning assistant text that you supplied for Claude to continue.

Check for both. In a tool loop, return the assistant turn whole, with its thinking block first.